While comparing a third-party library with the copy bundled in the Anthropic SDK for Python, a code reviewer called Hana notices that the bundled version has fewer files than the original. She wonders whether something was lost along the way.

The smaller set is what the directory's `NOTICE.md` describes. The SDK vendors httpx-aiohttp, which means it keeps a copy of that library's code in `src/anthropic/_vendor/httpx_aiohttp/`, and it takes only the `httpx2` variant. That variant consists of three files, `__init__.py`, `client.py` and `transport.py`, taken from `src/httpx_aiohttp/httpx2/` in the published `httpx_aiohttp-0.2.0.tar.gz` sdist. An sdist is a Python package's source distribution archive.

The upstream package also has an httpx-1.x variant, and the SDK does not vendor it. Hana should therefore compare the SDK's copy against the `httpx2` folder of that archive only.